To steer how a Claude reply begins, a developer can write its opening words and let the model carry on from there. Ending the `messages` array with `{"role": "assistant", "content": "The best answer is ("}` makes the response pick up directly after the parenthesis. A 400 error comes back instead if the chosen model lacks support for a trailing partial `assistant` response. The Messages API, whose parameters also fill each Message Batch request's `params`, calls this technique prefill.